Why would a skill pushed to GitHub ten minutes into a Claude Managed Agents (beta) session go unnoticed by the agent? Skills from a mounted repository are discovered a single time, using the repo state that was checked out when the session started, and a new session is where fresh discovery occurs. Only cloud sandboxes load them this way. The location scanned is the `.claude/skills` directory at the root of any repository mounted as a `github_repository` resource.